Having to type "go ahead" or "continue" to move an agent along is a sign that its turns are ending before the job is complete. The preceding message often reads like "Shall I apply this?" about something already requested, or "Next, I'll …" with no action following. Claude Fable 5.1 sometimes behaves this way if nothing in the prompt pushes it to finish. People who are pair programming, or otherwise staying in the loop, are well served by the pauses. Workloads that depend on the model's full ability to sustain long tasks are not.